**What async tools do**

The async tools feature of Claude Managed Agents frees an agent from waiting in silence on its tool calls. With it turned on, the agent writes short scripts, makes its calls from them, and goes on working and answering user messages while those calls run. Without it, a slow tool can leave users unable to ask the agent anything for minutes. Managed Agents is in beta, and its beta header is `managed-agents-2026-04-01`.